**Connecting Claude Code to Google Cloud without the login wizard**

For CI or a scripted enterprise rollout, Claude Code can be configured for Google Cloud's Agent Platform, formerly Vertex AI, through environment variables instead of the wizard. One variable turns the integration on, one sets the region, and one names the project. In PowerShell they look like this, with your own project ID substituted:

```powershell
$env:CLAUDE_CODE_USE_VERTEX = "1"
$env:CLOUD_ML_REGION = "global"
$env:ANTHROPIC_VERTEX_PROJECT_ID = "YOUR-PROJECT-ID"
```

If traffic has to go to a custom endpoint or gateway, override the endpoint URL (an example value is `https://aiplatform.googleapis.com/v1`) with the optional `ANTHROPIC_VERTEX_BASE_URL`.